A new operations hire at a drone-mapping company is writing an inventory of what the team's Terraform state reveals about its Claude Platform organization. He worries that encryption keys or telemetry credentials may be among the entries.

For organization resources, the Anthropic Terraform provider (beta) leaves these in state, in plain text:

* how workspaces and service accounts are laid out
* federation issuers and federation rules
* the identifiers of encryption keys
* the endpoint URLs and header names of OpenTelemetry destinations

Members' names, emails and roles join the list if the configuration uses the `anthropic_organization_user` or `anthropic_organization_users` data source.

State for these resources holds no secrets, and his inventory can say so. It should also note that a reader of the state learns which people and service accounts can act in the organization.